The Sentry triage quickstart for Claude Managed Agents cannot serve Sentry organizations that reject user-bound OAuth tokens. Its README gives the reason: the Managed Agents vault cannot send any authorization scheme but `Bearer`. The limitation lasts until the platform adds an authorization-scheme option to the `static_bearer` credential type. The interactive path through the Claude Code Sentry plugin is unaffected, because Claude Code holds that OAuth session itself.